Peak season is close for a moving company's estimate builder, and its engineer wants to try a newer self-hosted Claude Managed Agents release while keeping the option to return to the old one with all data intact.

The obstacle is dynamic workflows, a beta feature in which an agent writes a script that starts many agents. It is on by default. Once any workflow run has happened, even one that failed, a release that predates the feature can't start on the database. From then on, going back requires a backup from before that run, and later changes are lost.

To keep the option, turn the feature off before a first run. Turn workflows off in any `multiagent_20261001` agents, move clients and scheduled deployments to the new versions, then add this to the settings file (not `.env`) and apply the change:

```yaml
workflows:
  enabled: false
```